**Claude reports that the network blocks a domain in a cloud session**

During a Claude Code cloud session, Claude may say it couldn't fetch a page because the network blocks the domain, even after you approved that domain with a WebFetch allow rule. In cloud sessions the permission rule covers only part of what's needed. The remaining step is to add the same domain to the cloud environment's network access.